**Controlling how the server alters an image before the model sees it**

A caller of the Claude Messages API can choose how an image is transformed on the server ahead of the model observing it. The choice is expressed as key and value pairs: the key identifies a condition that the server transforms images for, and the value picks the transformation. Any condition left unmentioned retains its default behavior, so passing `{}` has the same effect as leaving the field out. This configuration object is `ImageTransformationsParam`.